**Q: Want a span of mine as the parent of an Anthropic Python SDK call. Does that work for session calls too, or just messages?**

Session calls can be wrapped this way. Get an OpenTelemetry tracer, open a span as the current span, and put the SDK call inside the `with` block:

```python
from opentelemetry import trace

tracer = trace.get_tracer("my-service")

with tracer.start_as_current_span("summarize_issues"):
    client.beta.sessions.events.send(
        session.id,
        events=[{"type": "user.message", "content": [{"type": "text", "text": "Summarize the open issues"}]}],
    )
```

In this example `client` is an `Anthropic()` client and `session` is an existing session. The call uses the SDK's `beta` namespace to send a `user.message` event. Because it runs inside the block, the `summarize_issues` span becomes the parent of the SDK span, and the SDK span in turn contains the Claude API span.